**How to Check a Claude Managed Agents Stream URL by Hand**

Before debugging client code, verify the raw request. Live previews, the `event_start` and `event_delta` events that show assistant text as it is generated, depend on the path, the headers and one query parameter.

**1. Pick the path for the level you want.**

```
GET /v1/sessions/{id}/events/stream
GET /v1/sessions/{sid}/threads/{tid}/stream
```

The first is the session-level stream and the second belongs to a single thread. `/events/stream` works at session level only, and `/threads/{tid}/events/stream` does not exist.

**2. Send the managed-agents beta header.** The thread endpoints are beta-gated, so a request without the header finds nothing there. A 404 therefore points to a wrong path, a wrong ID or a missing beta header.

**3. Add the preview parameter.** Repeat `event_deltas[]` once per event type. In a shell, bare `[]` is a glob pattern, so quote the URL or percent-encode the brackets:

```
GET /v1/sessions/{sid}/threads/{tid}/stream?event_deltas%5B%5D=agent.message
```

A 400 that names `event_deltas` means the opt-in is invalid. The accepted values are `agent.message` and `agent.thinking`, and a request may carry at most 100 values.

**4. Confirm that previews arrive.** If buffered events flow but no `event_start` or `event_delta` appears, there are two possible causes. The connection may not have opted in, because the parameter applies per connection and not per session. Otherwise the turn ran on a different thread; list `GET /v1/sessions/{sid}/threads` to find which one ran, and open that thread's stream.